The legal-clinic cold-start-interview skill in Anthropic's claude-for-legal repository has Claude look for a company profile shared across the claude-for-legal plugins, stored at `~/.claude/plugins/config/claude-for-legal/company-profile.md`. If the file exists, Claude is to read it, show a one-line confirmation and, once the user confirms, skip the company questions. If it doesn't exist, Claude is to ask those questions and save the answers using the template at `references/company-profile-template.md` in the plugin root, so the other legal plugins can read the profile.